**Q: Has Anthropic written anything practical on splitting work across helper agents in Claude Code? I'd like advice on when to bother, more than a config reference.**

Anthropic published "How and when to use subagents in Claude Code" on April 7, 2026. It is a practical guide to subagents, which are isolated Claude instances that take a task, do the work in their own context window and return only the result. The article covers when subagents help, how to invoke and direct them, and when their overhead isn't worth it. It describes itself as covering "the signals that tell you delegation is worth it," and its listed reading time is 17 minutes.